**`mcpServer` in `canUseTool` (TypeScript Agent SDK)**

`mcpServer` is an option that the TypeScript Agent SDK passes to the `canUseTool` permission callback for an `mcp__*` tool, meaning a tool served by an MCP server. It identifies the server that serves the tool and where that server's definition came from. Other tools have no `mcpServer` option. Agent SDK v0.3.274 or later is required.

```typescript
mcpServer?: { name: string; source: string };
```